**Q: New to MCP here. Is there a way for my server to send the user to a web page instead of collecting their answer inside the client app?**

Yes. The Model Context Protocol proposal SEP-1036 (created 2025-07-22, status Final) introduced exactly that as a `url` mode for elicitation. Elicitation is the existing client capability through which an MCP server asks the user for input.

In URL mode, the server directs the user to a trusted URL, which the user opens in their browser. The interaction then happens out of band, meaning that it bypasses the MCP client instead of travelling through it. The proposal extends elicitation with a second mode rather than creating a separate capability. SEP-1036 records the design as accepted, so check the current MCP specification and its changelog for the authoritative rules.